Three former classmates compare notes after each configured the same litigation plugin. One works inside a company, one at a firm, and one alone, and each got a different parting message.

That is by design in the cold-start-interview skill of the litigation-legal plugin (GitHub repository anthropics/claude-for-legal), which closes according to role:

- `in-house`: Claude says the practice profile is written, that every matter intake will read from it, and invites the user to run `/litigation-legal:matter-intake` on the most live matter.
- `firm-associate`: Claude presents the case theory, asks the user to check the pivot fact (the fact the case turns on), and asks, "What's the next deadline? Let's start there."
- `solo`: Claude notes the profile covers caseload shape, fee economics and office management plus case-theory and brief-style work, then offers `/litigation-legal:matter-intake` on the most live matter.